**When a member with a stolen trusted device can't sign in**

A member's laptop, enrolled in Trusted Devices for Claude Code Remote Control, is stolen, and the member can't sign in to Claude to reach account settings. An admin can step in from the admin console and revoke all of that member's sessions along with all of their enrolled devices. The revocation also covers devices still in the member's hands, so those need to be enrolled again. The admin action that does this is called **Sign out everywhere**.